A text adventure game keeps a single story going for hundreds of turns. Its developer moved from Claude Haiku 4.5 to Claude Sonnet 5.6, and notices that input usage late in a session is more than the visible dialogue seems to account for.

One reason is retained thinking. Claude Sonnet 5.6 always thinks, and the thinking from earlier turns stays in context, where it's billed as input. Long conversations can therefore cost more than they did on Claude Sonnet 4.5, Claude Sonnet 4 or Claude Haiku 4.5.

There is also more room to work with. Both the context window and the output limit are larger on Claude Sonnet 5.6 than on those three models. The developer should estimate costs from complete, long play sessions, because a short test accumulates little earlier thinking.